**A seven-part report for each performance issue**

Seven fields describe every problem found by one sample Claude Code review command: Issue, Location (file, function, line numbers), Impact (severity rated Critical/High/Medium/Low), Current Complexity (time/space, where applicable), Recommendation, Code Example (when possible) and Expected Improvement (if measurable). For well-optimized code, Claude is instead told to confirm that status, list the performance best practices properly implemented and mention any minor improvements possible. These reporting rules come from the "Output Format" part of `performance-optimization.md`, which Anthropic's CLAUDE.md guide gives as an example custom slash command.